**Worked example: comparing two museums' visitor information in separate tabs**

A user asks which of two museums opens earlier on Sunday. The application offers `claude-opus-5-5` the browser use tool (`browser_toolset_20260801`) through the Messages API and executes each call in its own browser. Both sites are already open, and the second museum's tab is active. One possible sequence follows.

**Call 1: `get_page_text` with no input.** Because `tab_id` is missing, the call applies to the active tab. This member returns visible text as plain text and favors the main article content, which suits a text-heavy visitor page. The Sunday hours appear in the result.

**Call 2: `read_page` with the first tab's `tab_id` and `filter` set to `"interactive"`.** The optional `tab_id`, accepted by every member outside the four tab-management ones, directs the read to the other tab. `read_page` returns the accessibility tree, tagging each element with a reference like `[ref_2]`. The filter restricts it to visible interactive elements. Leaving `filter` out would return every visible element, and `"all"` would add elements outside the viewport. Two more inputs could shrink the read: `depth` caps tree depth (15 by default, 1 at minimum), and `ref` confines it to one element's subtree.

**Call 3: `find` on that same tab.** The menu is crowded, so a `query` of `"opening hours link"` describes the element in natural language. Up to 20 matches come back, tagged the same way as `read_page` output.

**Calls 4 and 5.** `left_click` on the matching reference opens the hours page, and `get_page_text` reads it, both with that `tab_id`.

All of this page text is untrusted input, since any page can carry instructions written to manipulate Claude.